For every problem found in a piece of marketing content, the review records what the issue is, where it occurs, how severe it is and what change is suggested. Those four items match the table columns Issue, Location, Severity and Suggestion. The table appears under the heading Detailed Findings, in the format that the brand-review skill of Anthropic's marketing plugin (knowledge-work-plugins repository) instructs Claude to use.